Cacheable elements in Claude prompt caching cover most of a Claude API request:

- Tool definitions in the `tools` array
- Content blocks in the `system` array
- Text blocks in `messages.content`, in user and assistant turns
- Tool use and tool result blocks in `messages.content`, in user and assistant turns
- Images and documents in `messages.content`, in user turns

Every item on the list can be cached automatically or by being marked with `cache_control`.